**150K default, 50K minimum: which threshold is that?**

A token threshold that defaults to 150K and cannot go under 50K is the `trigger` option of compaction on the Claude API. The server checks it, so summarization of the conversation starts from token count and not from a tool call by the model. Apart from the threshold, two more settings can be configured, named `instructions` and `pause_after_compaction`. The feature's identifier is `compact_20260112`, and it requires the beta header `compact-2026-01-12`.